**Q: I've built plenty of decks by hand and know what misaligned boxes look like. Which properties does the Pitch Agent's pitch-deck skill actually require to match between neighboring boxes?**

That depends on how the boxes sit relative to each other. For vertically stacked boxes, the pitch-deck skill in Anthropic's financial-services repository requires four identical properties: left margin position, bullet indentation, text start position and box width. For horizontally adjacent boxes, it requires the same top position, the same internal padding and the same height. Height is the one property with a qualifier, since the skill asks for it to match "where possible".